A house-moving company's app shows intermittent 400 errors when customers interact with it while a crew-availability check is pending. Ordinary chat works; two buttons fail.

The app uses Claude Managed Agents with async tools, and the session is idle with the stop reason `requires_action`, meaning that a call waits on the client. In that state a `user.message` is accepted, and a `system.message` can follow it in the same request (Python):

```python
client.beta.sessions.events.send(session.id, events=[{
    "type": "user.message",
    "content": [{"type": "text", "text": "Add the piano to the inventory."}],
}])
```

Some requests are still rejected with a 400. The "set a goal" button sends a `user.define_outcome`, which is one of them. The "start over" button sends a `user.message` together with a `user.interrupt` in a single request, which is another. A `user.message` also gets a 400 once the session is at its budget.